Splitting one long C# file into three leaves a ferry-timetable app with unresolved type names. The environment code, the agent code and the session code each moved to a new class, and the imports stayed behind.

The C# SDK places every Managed Agents type (beta) in the namespace of its resource, so the call on `client.Beta` reveals the import. Types for `client.Beta.Vaults`, for instance, are in `Anthropic.Models.Beta.Vaults`. The three new files follow the same pattern:

```csharp
// Creating environments: client.Beta.Environments
using Anthropic.Models.Beta.Environments;

// Creating agents: client.Beta.Agents
using Anthropic.Models.Beta.Agents;

// Starting sessions: client.Beta.Sessions
using Anthropic.Models.Beta.Sessions;
```

A file that creates both an environment and an agent needs the first two lines. For any type whose exact name is unknown, look it up in the SDK repository instead of guessing.